A session budget in Claude Managed Agents is a hard dollar cap on the list cost of one session, enforced by the platform itself. List cost is what the platform meters for the session's tokens, web searches and running time. The budget works with any model that has a list price, and a deployment applies the same budget to each session it starts. The amount is given in cents, so "500" means $5.